An audit of the fictional Tamberwick Home support desk might ask whether the device log really has to be read whole. Raising that as an open question is a good result, says the answer key in anthropics/single-agent-loop-kit. Trimming the log to just its ERR lines would remove the large read, and the verdict for the `diagnostics` subagent would shift from `as-tool` to `fold`. The function in question is `fetch_device_logs`; the example keeps the `as-tool` verdict so that calling a subagent as a tool is also covered.